Claude Duet, Anthropic's proactive agent, left research preview on December 10, 2026, and Anthropic said that what it had learned shaped the version rolling out that day in four ways. By the company's account, that version finishes more of the work, interrupts the user less often, integrates more deeply with other Claude products, and shows the user more of what it is doing.